**Fast mode defaults with `anthropic` and `anthropic-messages` gateways**

Fast mode, which an agent requests by setting `speed` to `"fast"`, is accepted by default for three models on a self-hosted Claude Managed Agents server: Claude Fable 5.2, Claude Opus 5.5 and Claude Opus 5. These defaults apply when the inference provider is `anthropic` or a model gateway using the `anthropic-messages` format. Claude Opus 4.6 takes the setting too, although it runs at standard speed. For Claude Opus 4.8 the server refuses the setting, matching the Claude API.